Before accepting terms for the Enterprise Frontier Safeguards (EFS) beta on Claude Platform on AWS, check which organizations are linked to your Verification Portal profile at portal.anthropic.com. Each eligible one among them, along with your own organization, will have its activity recorded once you accept. An organization that you link after acceptance can end up in the same position. The feature that does this recording is the Compliance API, and accepting the EFS terms is what turns it on.